`include_default=true` is the parameter that makes List Workspaces, an Admin API endpoint on Claude Platform, return the organization's default workspace. Without it, the default workspace is left out of the results. List Workspaces is one of two ways to look up a workspace's ID. The other is the ID column of the Workspaces page in the Claude Console, at `platform.claude.com/settings/workspaces`, where the default workspace is listed along with the rest.